**Q: Our whole codebase is C++ and video performance matters most to us. I assume plain Win32 is the right UI choice for the Zoom Video SDK on Windows. Correct?**

Yes, on both counts. The decision matrix in the Zoom plugin's UI Integration Guide for Zoom Video SDK Windows (in Anthropic's knowledge-work-plugins repository) points to Win32 in two rows. When you need the best performance, it recommends Win32 because of the Canvas API, with which the SDK renders the video directly. When you have a C++ codebase, it recommends Win32 because there is no interop overhead. The SDK is native C++, so a Win32 app calls it without the C++/CLI wrapper that the WinForms and WPF options require.